`claude plugin validate --json` (Claude Code v2.1.259 or later) writes its report to stdout as one JSON object. Among the top-level fields, `success` matches the exit code's verdict, `strict` says whether warnings counted as errors, and `target` is the resolved path validated. `manifest` holds the manifest's own result, or `null` when the run had no manifest. `contents` covers files with an error, warning or note; each result names its `file` and has `errors`, `warnings` and `notes` arrays. For a directory with both a marketplace file and a plugin manifest, `manifest` carries the marketplace result while the plugin's results land in `contents`.